**Decision guide: where to turn with a question about Claude for legal work**

Anthropic's guide "Claude for the legal industry" points readers to different places depending on what they want to know.

**If you want instructions for a specific task,** use the legal tutorials on Claude.com. These step-by-step guides walk through contract review, triage of NDAs (non-disclosure agreements), legal research workflows, and installation of the legal plugins, among other topics.

**If you want to see how a working legal team uses Claude,** read the blog article "How Anthropic uses Claude for legal work." It describes the daily practice of Anthropic's own legal team, which uses Claude for contract redlining, marketing review, and PIAs (privacy impact assessments).

**If you want to know which enterprise controls apply,** the guide states that the entire Claude ecosystem for legal runs on the controls that regulated organizations require. The ones it names include audit logs, custom data retention, SSO (single sign-on), SCIM (System for Cross-domain Identity Management), and ISO/IEC 42001:2023 certification.

**If you want to explore how Claude fits your own firm or legal department,** there are two options. One is Anthropic's legal solutions page. The other is your Anthropic account team, reached at sales@anthropic.com.

Contract work appears in two of these places, in different ways: the tutorials teach contract review step by step, while the blog article shows contract redlining as something Anthropic's legal team does with Claude.